A warehouse-planning tool works through a long scheduling problem on Claude Fable 5.1. To save money, the team wants an older Claude model to answer the short questions in the middle, yet every answer is supposed to build on the reasoning done so far.

These two goals can conflict. When the older model cannot read the `thinking` blocks that Claude Fable 5.1 produced, the Claude API drops them for that turn and reports `model_binding_mismatch`. The request still succeeds, without that reasoning.

The team has to pick a routing policy. If the product needs the earlier reasoning on those turns, keep the whole conversation on the model that produced it and change models only at conversation boundaries, for example when a planner opens a new schedule. If the older model is required on certain turns, accept that those turns run without the newer model's reasoning. Editing the history fixes neither case.